Sofia builds a gateway that sits between clients and Model Context Protocol (MCP) servers. Trace information reaches her inside the message body, and she would like it to end up in HTTP headers. She also wants to know where reserved key names are being discussed.

MCP proposal SEP-414 (created 2025-04-25), which documents OpenTelemetry trace context in the `_meta` field, names two related proposals. SEP-2028 builds on SEP-414 for forwarding `_meta` values to HTTP headers, which matches Sofia's first goal. SEP-1788 deals with reserved keys in `_meta`, and SEP-414 says it should be updated with `traceparent`, `tracestate` and `baggage` when SEP-414 is implemented.

Sofia can read SEP-2028 for header forwarding and SEP-1788 for reserved keys. SEP-414 is a historical record, so the current MCP specification tells her what is actually required.